A staff engineer has an AI-assisted way of working that serves her well, but she can't tell whether it would carry over to someone else's project. Dexter Horthy of HumanLayer got his answer from a single day. After months of refining Claude Code workflows internally, he began sharing them with close founder friends. In Anthropic's November 2025 article on Y Combinator (YC) startups, he recalled: "The moment that told me we needed to go all in on this was an all-day pairing session with Vaibhav from BoundaryML (YC W23)." Vaibhav was skeptical at first. By Horthy's account, he was sold after the two spent 7 hours shipping what would normally be 1-2 weeks of work, and Horthy realized the workflow could work for other teams and other codebases.